**Identifying the account and finding tools in AI CRM by MakeBox**

Which account is current, which CRM (customer relationship management) tools can be found, and how the user's permissions are followed: these three matters are grouped together in AI CRM by MakeBox, a Claude marketplace plugin. All of them concern work in the authorized AI CRM by MakeBox location. The plugin's listing assigns them to the component `ai-crm-overview`.